A Claude Code session can come back shorter, or even empty, after `/tui fullscreen` relaunches it into fullscreen rendering (a research preview). The explanation is an earlier `/rewind`. Claude Code restores what was on screen at the time of the switch, even though a longer transcript is saved on disk. Messages you rewound past are therefore absent from the new session, and if the rewind went back beyond your very first message, no conversation appears at all.